For months, Dmitri's support agent has relied on a function he wrote himself: it watches the conversation length, makes a separate call to summarize the history, and rebuilds the message list. He wants to retire it and needs the exact names of the built-in replacement.

The Claude API offers server-side compaction, a first-party feature that summarizes a long conversation and carries on from that summary, with no orchestration infrastructure to build. Two strings matter, as given in the Claude Cookbook context engineering notebook of March 20, 2026:

- Identifier: `compact_20260112`
- Beta header: `compact-2026-01-12`

They carry the same date in different formats: the identifier uses an underscore and unbroken digits, while the header uses hyphens. Dmitri should not confuse this header with `context-management-2025-06-27`, which is the beta header listed for tool-result clearing, a separate feature. As with any compaction, the summary is lossy by design.